Joining a TypeScript Agent SDK result against server-side timestamps calls for the time at which Claude Code dispatched the API request, in epoch milliseconds. That value appears under three conditions: the result is a success result, its turn sent an API request, and it also carries `user_message_uuid`, the `uuid` of the message you sent that the turn answered. On `SDKResultMessage` it is called `request_sent_wall_ms`.

```typescript
import { query } from "@anthropic-ai/claude-agent-sdk";

for await (const message of query({ prompt: "Hello" })) {
  if (message.type === "result" && message.subtype === "success") {
    console.log(message.user_message_uuid, message.request_sent_wall_ms);
  }
}
```